The ERP Pre-Sync report from TRES Finance (`PRE_SYNC_JOURNAL`) comes with a firm instruction in the tres-report-advisor catalog of the TRES Finance plugin for Claude Code: "Always review this before syncing to catch missing accounts and wrong mappings." The sync in question sends data to an enterprise resource planning (ERP) system. The catalog lists four uses: finding misconfigured transactions, locating transactions that have no chart-of-accounts (COA) rules, verifying debits and credits, and testing rules before sync.